**`client.beta.messages.create` with `max_tokens=20000`: the maximum-output pattern**

`client.beta.messages.create` is the Anthropic Python SDK call in the pattern for drawing as many tokens as possible from `claude-opus-5-6`. A `match` on `response.stop_reason` sorts the outcome into context limit reached, requested tokens generated exactly, or natural completion for every other value. `response.usage.output_tokens` gives the count. Requests enabling Resumable Messages (beta) follow that feature's steps instead.

```python
response = client.beta.messages.create(
    model="claude-opus-5-6",
    messages=[{"role": "user", "content": prompt}],
    max_tokens=20000,
)

match response.stop_reason:
    case "model_context_window_exceeded":
        print(f"Generated {response.usage.output_tokens} tokens (context limit reached)")
    case "max_tokens":
        print(f"Generated {response.usage.output_tokens} tokens (max_tokens reached)")
    case _:
        print(f"Generated {response.usage.output_tokens} tokens (natural completion)")
```